Midway through updating a supplier list, a purchasing assistant sees his browser helper open a page he never mentioned. He is unsure whether to let it continue.

Anthropic's advice for Claude in Chrome is to pause and review whenever Claude acts unexpectedly. Some sites hide instructions that override the user's. Anthropic's classifiers provide a defense, but unexpected behavior still calls for a stop and a look.

Two more habits apply. Claude asks before financial, personal or work-critical actions, and Anthropic recommends reviewing those prompts carefully. And when something looks wrong, he should report it through the feedback options, which is how Anthropic catches attacks it hasn't seen.